While sizing capacity for a ticket-resale fraud reviewer, an engineer assumes that consultations made through a cheaper model come out of a separate allowance from the team's direct calls to `claude-opus-5-6`.

They share one allowance. The reviewer runs `claude-sonnet-5` as the executor with the advisor tool (beta header `advisor-tool-2026-03-01`), and `claude-opus-5-6` is the advisor it consults. Advisor calls draw from the same per-model rate-limit bucket as direct calls to the advisor model, so both kinds of traffic belong in one estimate.

The two limits also fail differently. When the advisor is rate-limited, the request succeeds, the `advisor_tool_result` block carries `error_code: "too_many_requests"`, and the executor goes on without further advice. When the executor is rate-limited, the entire request fails with HTTP 429. Monitoring has to watch both the status code and the response content.